**What knobs does a Claude Code admin actually have for MCP servers?**

There are three mechanisms for controlling MCP (Model Context Protocol) servers in Claude Code, and each does a different job:

- `managed-mcp.json` is a file that deploys a fixed set of servers.
- `managedMcpServers` is a managed setting that provides servers alongside the ones users add themselves.
- `allowedMcpServers` and `deniedMcpServers` are an allowlist and a denylist that filter what users configure.

Pick by goal. Use the file when you want to define the server set yourself, the managed setting when you want to hand everyone some servers without taking theirs away, and the two lists when users should keep configuring servers within your limits. A restriction pattern can use one mechanism or more than one.